To keep his support bot's prompts small, Darius edits a config file by hand before each demo and comments out the tools he guesses won't be needed. He often guesses wrong. His bot is a Model Context Protocol (MCP) host, meaning the application that connects a model to MCP servers, and progressive tool discovery replaces his manual pruning.

The pattern has three parts. First, the host fetches tool definitions with `tools/list` as normal, but defers injecting them into the model's context. Second, it gives the model a lightweight meta-tool named `search_tools`, a tool for finding other tools. Third, it loads full definitions into context only as they are needed. Fetching stays as it was; what changes is the moment the model sees a definition.

```typescript
// The model calls the host's lightweight search tool
search_tools({ query: "update salesforce record" })
```